# How to run the sim_finalize step of Clinical Trial Forecast

These steps follow `clinical-trial-forecast/prompts/sim_finalize.md`, the prompt that Anthropic's Clinical Trial Forecast skill (GitHub repository `anthropics/life-sciences`) gives Claude for documenting an accepted Monte Carlo simulation of a trial.

1. **Read the inputs.** Open `brief.md`, `params.json`, `simulate.py`, `results.json` and `sim_report.md`. They sit in a sandboxed directory alongside `run_log.txt` and `figures/`. The available tools are Read, Write, Edit, Glob, Grep and Bash with python3, numpy, scipy, pandas and matplotlib; the network and other directories are out of reach.
2. **Write `finalize.py`.** Leave `simulate.py` and `params.json` unedited, because both are frozen. If per-simulation arrays are needed, have the new script import or re-run the model using the original seed and the same `n_sims`, and record the runtime.
3. **Move long runs to the background.** A run that may take over 4 minutes is started with `bg.py`, and the step then continues in a later part.
4. **Produce the four JSON files and the figures.**
5. **Cross-check the identifiers.** Use grep to confirm that each parameter id in `params.json` appears in `parameter_metadata.json`, and confirm that the `params_used` of every stage in `flow.json` exist.
6. **Write `finalize_log.txt`.** State what was computed, which records it came from and any discrepancy with `results.json`. The headline numbers must show no discrepancy. If the re-run differs beyond Monte Carlo error, stop and report it in `issues`.
7. **Return the JSON result.** Its fields are `status`, `pts_overall`, `mc_se`, `n_sims`, `files` (relative paths produced), `summary` (at most 200 words) and `issues` (anything unresolved). The value of `pts_overall`, the overall probability of success, must equal the one in `results.json` to 3 decimals.